Something has to tell a Python application that the command Claude asked for has finished printing, and a pipe to a running shell will not do so, since it never signals end-of-file. Anthropic's session example for the Claude API bash tool makes the shell announce it. Inside `execute_command`, the text sent to stdin and then flushed is:

```python
f"{command}\necho {sentinel}\n"
```

Stdout is then read line by line until one contains the echoed value, and that line is dropped from the returned output. The value, built fresh for every call as `f"__CLAUDE_BASH_DONE_{uuid.uuid4().hex}__"`, is called the sentinel.